Before any Zoom SDK code goes into a Flutter project on Windows, Flutter itself should be installed and confirmed working. A developer can clone the stable branch into a chosen folder with `git clone https://github.com/flutter/flutter.git -b stable --depth 1 <install path>` and then verify it with `flutter.bat --version` and `flutter.bat doctor -v`. A shell that lacks Flutter on its PATH needs the complete path to `flutter.bat` for every command. These steps come first in the Flutter setup guide of the Video SDK skill in the Zoom plugin, which is a partner-built Claude plugin kept in Anthropic's knowledge-work-plugins repository on GitHub.